**Planning note: a day-long document project in Claude**

A researcher on a paid Claude plan intends to spend a full day working through a large set of documents in one chat. Conversation length and plan usage are separate limits, and the plan should allow for both.

**Conversation length.** Code execution should be enabled. On paid plans with code execution on, Claude summarizes earlier messages by itself when the conversation nears its context limits. Nothing is dropped from the chat history: it is kept in full, and Claude can reference it even after a summary has been made. Under these conditions length limit errors are rare in normal use.

**The opening message.** A very large first message is one case in which a length limit error can still occur. The researcher has four options if it does. The documents can be divided into smaller chunks that are processed separately. Key sections can be summarized or extracted before sending. Claude can be asked first to identify the most relevant portions. A new conversation can be started.

**Plan usage.** The plan has a weekly limit, and a five-hour session limit applies as well unless the account is a verified Ultra account. Some plans also have a weekly limit specific to Fable. Claude signals that a limit is near with "Approaching session limit" or "Approaching weekly limit," or with a figure such as "You've used X% of your weekly limit" when the percentage is available. These warnings concern plan usage, while a length limit error concerns the size of the input in a chat.